**How to save a downloaded file to disk with the Anthropic C# SDK**

A file download from the Claude API is a binary response: content that shouldn't necessarily be parsed, as opposed to JSON that maps onto a typed object. In the Anthropic C# SDK, methods of this kind return `HttpResponse`, and you move the bytes yourself.

1. Describe the request. As with other SDK calls, you fill in a `Params` class and pass it to the corresponding client method. Here the class is `FileDownloadParams`, in the `Anthropic.Models.Files` namespace, and its `FileID` property identifies the file.
2. Await `client.Files.Download(parameters)` to get the `HttpResponse`.
3. Call `ReadAsStream()` on that response to obtain a stream of its content.
4. Open the destination and copy into it with `CopyToAsync`.

```csharp
using System.IO;
using Anthropic;
using Anthropic.Models.Files;

AnthropicClient client = new();

FileDownloadParams parameters = new() { FileID = "file_011CNha8iCJcU1wXNR6q4V8w" };
var path = "/home/user/documents/report.pdf";

using var response = await client.Files.Download(parameters);
using var contentStream = await response.ReadAsStream();
using var fileStream = File.Open(path, FileMode.Create);
await contentStream.CopyToAsync(fileStream);
```

The target of `CopyToAsync` does not have to be a file. Any .NET `Stream` works in place of `fileStream`.

Compare this with creating a message. There the request class is `MessageCreateParams`, the method is `client.Messages.Create`, and the SDK deserializes the reply so that the returned `Task<Message>` yields a ready C# object. The request side looks alike in both cases, while the download leaves you with a stream to read.